Claude 3.7 Sonnet was described by Anthropic as "our latest and most intelligent model to date" in the announcement of the upgraded Anthropic Console, which added support for it. Anthropic said Claude 3.7 Sonnet can respond in two ways: with near-instant responses, or with extended, step-by-step thinking that is made visible to the user.